**Bill went up after moving to a Claude 5 model**

*We swapped the model name to a Claude 5 model and changed nothing else. We never set `thinking`, so surely we can't be paying for it. Why are costs higher?*

Leaving `thinking` unset doesn't mean thinking is off. Claude 5 and later models think by default, and thinking is billed as output. If your code came from a model where thinking is off by default, it began paying for thinking when you switched.

To bring the cost down, lower the effort setting and measure the result. Record `usage.output_tokens_details.thinking_tokens` from your responses before the change and again after it, then compare the two to see how much thinking the lower effort removed.